Kofi keeps his shopping assistant inside a large shared repository whose top folders contain instruction files written for the team's coding work. He worries that those instructions could reach the customer-facing assistant, and that a shopper's message might be altered on its way to the model.

The `make_options` function in `shopping_agent_sdk`, the Claude Agent SDK runtime in Anthropic's `anthropics/commerce-agents` repository, handles both. It stops the Claude Code CLI, which the SDK starts, from loading any `CLAUDE.md` above the working directory, so files higher up in Kofi's repository stay out of the context. It also sets `verbatim_prompts` and turns file mentions off, so the CLI sends user text to the model unchanged. Kofi gets both behaviors by building his options with `make_options`.